The workspace ID on Claude Platform on AWS identifies a workspace that you create in the AWS Console after account setup is complete. Each workspace is bound to a single AWS region. IDs have the form `wrkspc_` followed by an alphanumeric identifier. You can look one up in two places: under **Workspaces** in the Claude Console, or in the **Workspaces** section of the service page in the AWS Console.